**Q: How We Claude Code, phase 1: how is Claude meant to interview me, and about what?**

Claude is asked to use the AskUserQuestion tool, which the prompt names as the way to put its interview questions to the user. The phase 1 prompt of the "How We Claude Code" workshop, found at `how-we-claude-code/phase-1-exploration/PROMPT.MD` in Anthropic's anthropics/cwc-workshops GitHub repository, says to "interview me in-depth using the AskUserQuestion tool about what to build". The subject is the bill-splitting app that the user wants to make. The prompt also sets a focus for the questioning: "pulling out any ambiguities to create a spec". In practice, the request is for Claude to draw out whatever is unclear in the user's idea so that a written product spec can come out of the conversation.